Anthropic's webinar "Securing & Governing Claude: The Compliance API and Security Integrations" says that Claude plugs into the security stack a team already runs. It shows how two kinds of data, conversation content and activity events, flow into the team's existing tools. According to the webinar, this applies across both Claude Enterprise and Claude Platform.